**No subscription includes the 1M window for Sonnet 4.6**

Moving up to Max or Ultra doesn't remove the need for usage credits when you want a 1 million token context window on Sonnet 4.6 in Claude Code. Team and Enterprise plans have the same requirement, and so does Pro. Only API and pay-as-you-go users have full access. The variant in question is named `claude-sonnet-4-6[1m]`.